`high` and `xhigh`, two levels of the Claude API's effort parameter, show substantially more tool usage from Claude Sonnet 5 in agentic search and coding. Effort is one of two levers for an agent that uses its tools too little. The second is the prompt, which can state explicitly when and how the tools should properly be used. Web search tools that Claude Sonnet 5 leaves untouched, for example, call for a clear description of why and how the model should use them.